**Q: Where does Claude sit in Wordsmith's stack, and what does AWS Bedrock add?**

Claude is the core of the drafting engine at Wordsmith, the AI legal technology company for in-house teams. Anthropic's case study says Wordsmith put it there after its model-agnostic evaluation framework, one not tied to any particular model, "lit up green" across the board. The integration with AWS Bedrock supplied the infrastructure control Wordsmith needed: ephemeral data handling, jurisdiction locking and scalability across regions. According to the case study, this setup lets Wordsmith keep data ephemeral and jurisdiction-locked for EU and US requirements.